**`/terminal-setup` in Zed: when the keymap is left unchanged**

Claude Code's `/terminal-setup` command, when run in Zed, tries to add a keybinding to Zed's `keymap.json` file. If it can't complete that update, it leaves the file exactly as it was. The message it prints begins with a line naming the cause, gives the path to your keymap, and includes the keybinding block it meant to add. To finish the setup by hand, copy that block into the top-level array of `keymap.json` at the path shown in the message.